**Will the Compliance API chat endpoints give me Claude Code transcripts too?**

*I'm scoping an export tool and assumed one set of endpoints covers everything people do with Claude.*

No. The Compliance API endpoints for chats, files and projects handle claude.ai content: chat content, file uploads, projects and project attachments, which they can both retrieve and delete. Transcripts of sessions in apps such as Cowork and Claude Code are covered separately, under session transcript retrieval.

Check your plan before building, because these endpoints are available only to Claude Enterprise organizations. They exist to serve compliance reviewers and support three kinds of work: eDiscovery (electronic discovery) exports, data loss prevention (DLP) enforcement, and account-deletion responses.